Ramp and Expensify supply card spend and expense detail to the month-end-prep skill in Anthropic's Small Business plugin, closing the gap between what was actually spent and what has been coded. The skill pulls outstanding transactions and unsubmitted expenses and flags anything uncoded as an open item in the close packet, the report forwarded to accountants and lenders. Its example:

```
Open items:
  USD 4,180 in Ramp card spend, 23 transactions, not yet coded
  USD 610 in Expensify reports submitted but not approved
```